**I'm nervous that renewing the cert through the `setup` service will initialize my MCP tunnel all over again. Will it?**

It won't run the `init` arguments. In a Docker Compose deployment of MCP tunnels on Claude Platform (research preview) with programmatic access, the `setup` service's `command` holds the `init` arguments. Arguments you type after the service name replace that `command`, while the service's `entrypoint` stays in place.

So when you run this from `mcp-tunnel/`:

```bash
docker compose run --rm setup renew-cert --output=dir:/data
```

the container executes `/setup renew-cert --output=dir:/data`, with your renewal arguments standing where the `init` arguments would otherwise be.